**`CLIJSONDecodeError` in the Python Agent SDK**

`CLIJSONDecodeError` is the exception that the Python Claude Agent SDK raises when a single message from Claude Code is longer than the `max_buffer_size` option allows. That option defaults to 1,048,576 characters. With the default in place, the error reads:

```text
Failed to decode JSON: JSON message exceeded maximum buffer size of 1048576 bytes...
```

The wording says "bytes", but the limit is a count of characters. It applies to one message at a time, and the option is set in `ClaudeAgentOptions`.